# Briefing: the estimated tax summary in the tax-season-organizer example

**What it is.** The tax-season-organizer skill, part of Anthropic's Small Business plugin in the anthropics/knowledge-work-plugins repository on GitHub, illustrates a quarterly estimated tax calculation with an invented sole proprietor. The summary is the last of the example's four steps. It follows pulling the year-to-date profit and loss report (P&L) from QuickBooks, asking about earlier estimated payments, and running the calculation.

**How it is headed.** The top of the document carries the preparation date and two labels:

```
## Estimated tax summary — Q2 2025
Prepared April 24, 2025 · For review by your accountant · Not tax advice
```

**What it contains.** The body reports year-to-date and annualized net profit, the business type assumed, self-employment tax, a federal income tax estimate, total annual liability and the quarterly payment. A safe harbor note and a list of assumptions close it.

**The safe harbor note.** This note concerns avoiding an underpayment penalty. According to the example, total 2025 payments should reach at least 100% of the 2024 tax, or 110% where 2024 AGI (adjusted gross income) exceeded USD 150,000. The user is told to get that figure from their accountant.

**The assumptions.** Marked for review with an accountant, the list names the assumed federal bracket, the assumed sole proprietor structure and the annualization of Q1 × 4. It also records omissions: state taxes are not included, and retirement contributions, home office and vehicle are not applied.